**My code looks up `event.id` on preview events in Claude Managed Agents and can't tie them to the finished reply. Which field should I be joining on?**

Join on the previewed event's `id`, which shows up under a different path on each event type. In the event deltas beta, `event_start` and `event_delta` aren't like persisted events: they have no `id` of their own and no `processed_at`. The only identifier they carry belongs to the event they preview. On `event_start` it is nested, as the `id` inside the `event` object. On each `event_delta` it is the top-level `event_id`. On the buffered `agent.message` it is the top-level `id`. All three always hold the same value, for example `sevt_01abc...`, so one key connects the whole preview to its final message.